**Q: Saved a checkpoint UUID. Can I use it to rewind from a brand-new session?**

No. In the Claude Agent SDK, a file checkpoint is tied to the session that created it. A checkpoint is a prompt that starts a turn, and the UUID of its user message is the restore point, so that UUID belongs to the session where the prompt ran.

Store the session ID alongside the checkpoint UUID. To rewind later, resume that same session with file checkpointing enabled. In Python, with `session_id` and `checkpoint_id` captured from the original run:

```python
async with ClaudeSDKClient(
    ClaudeAgentOptions(enable_file_checkpointing=True, resume=session_id)
) as client:
    await client.query("")
    async for message in client.receive_response():
        await client.rewind_files(checkpoint_id)
        break
```